An API developer has written testing guidance for his Claude Code plugin and wonders what decides when it gets used, since he has built no shortcut for it. His guidance is a skill, a directory under `skills/` that contains a `SKILL.md` file. The plugin-structure skill in Anthropic's claude-plugins-official repository states that Claude Code autonomously activates skills based on task context matching the description. That description is a field in the YAML frontmatter of `SKILL.md`:

```markdown
---
name: Skill Name
description: When to use this skill
version: 1.0.0
---
```

Because the task context is matched against this text, the field should say when to use the skill. For a skill stored in `skills/api-testing/`, he replaces the placeholder with a description of the API testing tasks it is meant for.